**The render came back and it does look like my creator, more or less. How do I tell whether `nano-banana-2` really edited her photo or made a new one?**

Resemblance alone doesn't settle it. The QuickDesign skill has Claude open the rendered UGC edit and ask one question: "does this look like the user's selfie with a tweak, or like a fresh AI render of someone who resembles the user?" The first outcome is the correct one. The second means the prompt was compose-style, that is, worded so that the model generated a new frame inspired by the avatar instead of modifying it. According to the skill, compose-style output from `nano-banana-2` preserves identity but loses the selfie's lighting, grain and lo-fi authenticity.